A team leader at a support center is preparing to tell her agents about a planned AI rollout, and they'll ask how the work gets divided between people and software. Anthropic's StubHub case study describes one arrangement. At the live event marketplace, Claude works alongside human agents to provide fast, accurate, policy-compliant support at scale. Timothy Addison, Engineering Org Chief of Staff at StubHub, specified which cases Claude takes in full: "Claude handles the full customer journey for routine cases, from inquiry to resolution." His claim is limited to routine cases. Addison also said Claude had changed how StubHub views customer service: "It's now becoming a core part of our product experience that enhances customer satisfaction." The team leader can cite both points as Addison's statements.